**A schema field that asks for reasoning, and the refusal it can cause**

An invoice extractor on the Claude API adds a schema field requesting Claude's reasoning for each value, and some responses stop matching the schema. Such a field can lead to a refusal for reasoning extraction, the category `reasoning_extraction`. Once a request is refused, for this or any other reason, the refusal outranks the schema and the output may not conform. The safeguard for code that uses structured outputs is to read `stop_reason` first and skip parsing when it equals `"refusal"`.